**Sketching an event handler for Managed Agents with async tools. What does my side actually send back for tool calls?**

Two event types, both prompted by what you read on an open event stream. Async tools are a beta feature of Claude Managed Agents that lets the agent keep working while calls are open.

- **`user.custom_tool_result`**: when an `agent.custom_tool_use` event arrives and the call is allowed, start your tool, then send this event when the tool completes.
- **`user.tool_confirmation`**: when an `agent.tool_use`, `agent.mcp_tool_use` or `agent.custom_tool_use` event has `evaluated_permission` set to `ask`, review the call and send this event with your decision.

In both cases your handler keeps reading the stream while the tool runs or the review is under way. A custom tool call that needs confirmation takes the confirmation before the result.